**Setting the starting audio and video state in the Zoom Video SDK for Linux**

Whether a client begins with video on, connects to audio, or begins muted is decided by three bools in the Linux Zoom Video SDK's join parameters. Starting with video is `localVideoOn`, found in `videoOption` (type `ZoomVideoSDKVideoOption`). Connecting to audio is `connect` and starting muted is `mute`, and both belong to `audioOption` (type `ZoomVideoSDKAudioOption`). The enclosing struct is `ZoomVideoSDKSessionContext`. This example joins with audio connected but muted and video off.

```cpp
void setOptions(ZoomVideoSDKSessionContext& context) {
    context.videoOption.localVideoOn = false;
    context.audioOption.connect = true;
    context.audioOption.mute = true;
}
```